Beatriz's translation service saves a resumption token, the value that lets a stopped reply be continued, and gives it to a thread to finish a long document. That attempt failed. She also copies the thread's settings to start jobs for other documents.

On a message thread (beta) in the Anthropic TypeScript SDK, where resuming needs `resumption` enabled and the `resumption-2026-10-08` beta, her next step depends on whether the thread kept her message. It did if `thread.messages` is longer than before the call. If the thread did not keep the message, she passes the token again when she retries.

Otherwise the token stays in `thread.params`. Before Beatriz reuses those params with other messages, such as the next document, she removes the token from them.